Inside an agent config for Claude Managed Agents are four items: tools, skills, model and system prompt. The config has two properties that matter after it is first written. It is reusable, so it can serve more than one session (a session is a single run of the agent). It is also versioned. The sandbox is not one of the four items, because the separate environment config describes it.